`pdf/reference.md` is a bundled reference file in Anthropic's example PDF Agent Skill, titled "PDF Processing Advanced Reference". It carries what the main instructions in `SKILL.md` leave out: advanced PDF processing features, detailed examples and additional libraries. One of those libraries is `pypdfium2`, a Python binding for PDFium, which is Chromium's PDF library. As bundled content, the file is loaded by Claude only when needed.